**A domain entry that changes nothing for GitHub**

A DevOps administrator tries to control Claude's code work in Slack by editing the allowed domains, then by changing the environment's network access setting. GitHub calls behave exactly as they did before.

He is adjusting the wrong controls. In an Anthropic-hosted environment, a Claude Tag channel session's GitHub API requests and git operations go through a dedicated GitHub proxy instead of Agent Proxy, the layer that handles other outbound traffic. A credential's allowed websites, an allowed domain, and the environment's network access setting don't govern this traffic.

The GitHub proxy keeps the GitHub credential outside the session's sandbox, and it applies its own push and GraphQL restrictions. To change what Claude can reach on GitHub, the control to look at is the set of repositories an admin granted to the channel.